# How to Test a Zoom Webhook Endpoint Before Launch

These steps follow the webhooks subscriptions reference in the Zoom plugin, a Claude plugin for Zoom integrations found at `partner-built/zoom-plugin` in Anthropic's `knowledge-work-plugins` repository. A webhook subscription tells Zoom which events to send and which HTTPS endpoint should receive them.

**1. Consider a separate development subscription.** Zoom integrations are not limited to one subscription. The reference notes that several can be created, and keeping production and development endpoints apart is one of its four listed reasons. The others are sending different events to different endpoints, organizing by event type, and routing events to different microservices.

**2. Expose the local server.** The endpoint must be publicly accessible, and for local development the recommended tool is ngrok:

```bash
ngrok http 3000
```

**3. Validate signature handling before going live.** The reference's Express handler verifies each request with this function and answers 401 when the check fails:

```javascript
function verifyWebhookSignature(req, secret) {
  const message = `v0:${req.headers['x-zm-request-timestamp']}:${JSON.stringify(req.body)}`;
  const hashForVerify = crypto
    .createHmac('sha256', secret)
    .update(message)
    .digest('hex');
  
  const signature = `v0=${hashForVerify}`;
  return signature === req.headers['x-zm-signature'];
}
```

**4. Read the webhook logs.** They are located in the Zoom Marketplace portal, under App → Webhooks → Logs.

**5. Account for retries.** According to the reference, Zoom retries a failed webhook up to 3 times, where a failed webhook is one that gets a 5xx response.